**I'm building the `entity` block of an OCSF event for an `org_security_control_attestation_updated` activity from the Compliance API. What goes in it, and does the old status belong there too?**

Under the mapping to the Open Cybersecurity Schema Framework (OCSF) 1.6.0, begin with two constants: `entity.type_id` is `99` (Other) and `entity.type` is `Security control attestation`. Then copy three fields without changes. `control` goes to `entity.uid`, `status` (the attestation's value) goes to `entity.data.status`, and `review_date` (the attestation's end date) goes to `entity.data.review_date`.

The old status sits outside `entity`: `previous_status`, the value before the change, is copied to `unmapped.previous_status`. This sample has no review date:

```json
{
  "entity": {
    "type_id": 99,
    "type": "Security control attestation",
    "uid": "mdm_chat_required_organization",
    "data": { "status": "completed" }
  }
}
```